A developer at a captioning startup already reacts when Zoom reports that a meeting's stream has stopped. He also wants to notice when the control connection itself shuts, see why, and have a place to try again.

The RTMS lifecycle guide in the partner-built Zoom plugin (anthropics/knowledge-work-plugins) handles both signals. RTMS streams Zoom media using a signaling WebSocket and a media WebSocket. Alongside the `meeting.rtms_stopped`, `webinar.rtms_stopped` and `session.rtms_stopped` webhooks, the guide listens for the signaling socket's `close` event, which supplies a code and a reason:

```javascript
signalingWs.on('close', (code, reason) => {
  console.log('Signaling closed:', code, reason);
  // Implement reconnection if needed
});
```

The example only logs the code and reason. Its comment marks this handler as the spot for reconnection logic if an application needs it, so he writes that part himself inside the callback.